**My chat history strictly alternates user and assistant. If I slice off the last four messages to keep, will preserved thinking survive compaction?**

That slice meets the condition on cut position, provided the history ends in an assistant reply. In keep-tail compaction (a Messages API beta, header `compact-2026-09-04`), older messages are summarized and newer ones are resent verbatim. On a Claude model with preserved thinking, a cut between an assistant reply and the next `user` message is an accepted position for keeping returned thinking blocks valid. In Python:

```python
KEEP_TURNS = 2
split = -2 * KEEP_TURNS
older, recent = history[:split], history[split:]
```

With one `user` message and one reply per turn, `recent` begins with a `user` message. Position is only one of the conditions for kept thinking, so the others must hold too. Also keep every tool call on the same side as its result.